Group members are a resource of the Claude Admin API, nested under a group's path and available to Claude Enterprise (claude.ai) organizations only:

```text
GET    /v1/organizations/rbac_groups/{rbac_group_id}/members
POST   /v1/organizations/rbac_groups/{rbac_group_id}/members
DELETE /v1/organizations/rbac_groups/{rbac_group_id}/members/{user_id}
```

`GET` reads who is in the group, `POST` adds a member, and `DELETE` removes one. Reading and adding share a path, whereas the removal path ends with the `user_id` of the member being taken out.